A contractor is handed three AWS values by his client: an access key ID, a secret access key and a session token. His curl command for viewing the client's agent sessions has a place for the first two, and he cannot see where the third goes.

When listing Managed Agents sessions on Amazon Bedrock (a beta endpoint, `GET /anthropic/v1/sessions`), the AWS session token travels in its own header, `x-amz-security-token`. It accompanies the SigV4 signing options, where SigV4 is AWS Signature Version 4 request signing:

```bash
--aws-sigv4 "aws:amz:$AWS_REGION:bedrock" \
--user "$AWS_ACCESS_KEY_ID:$AWS_SECRET_ACCESS_KEY" \
-H "x-amz-security-token: $AWS_SESSION_TOKEN"
```

The key ID and secret stay in `--user`, separated by a colon, and the token stays out of that option. The header is written in double quotes so that the shell substitutes the value of `$AWS_SESSION_TOKEN`.